An eDiscovery technician has received a batch of scanned letters along with a pile of emails, many of which look like slightly altered copies of one another. He wants the scans turned into text and the repetitive emails grouped, and he wonders whether such large tasks can be started through Claude.

The Epiq Discover tools in the Claude marketplace include what the listing calls "heavy document jobs" on the Epiq Discover eDiscovery platform. Four kinds are named: OCR (optical character recognition), imaging, exports, and near-duplicate detection with threading, written as "near-dupe + threading". OCR fits his scans, and near-duplicate detection with threading fits the emails. Long-running operations return a job handle, which is polled with `get_jobs`, and a finished job carries a `downloadHandle` for its output.